**The session tool runner in the Go SDK for Claude Managed Agents**

A custom tool is one that the client executes when the agent calls it. The Go SDK includes a session tool runner, in the beta sessions API, that takes over three chores: it runs the custom tool calls that are allowed, it sends each result back to the session, and it reconnects.

The runner is built from a context, a session ID and an options struct:

```go
runner := client.Beta.Sessions.Events.NewToolRunner(runCtx, session.ID, anthropic.SessionToolRunnerOptions{
    Tools:   []anthropic.BetaTool{runTests},
    MaxIdle: anthropic.Ptr(time.Duration(0)),
})
defer runner.Close()
for _, err := range runner.All() {
    if err != nil && !errors.Is(err, anthropic.ErrSessionTerminated) {
        panic(err)
    }
}
```

In this listing, `runCtx` is a cancellable context shared with the application's own event loop, which runs beside the runner. The value `runTests` is an `anthropic.BetaTool` made with `toolrunner.NewBetaToolFromJSONSchema`. Every entry in `Tools` has to carry the same name that the tool has on the agent.

`MaxIdle` controls the idle timeout. It takes a pointer, and a pointer to a zero `time.Duration` turns the timeout off.

Ranging over `runner.All()` is what drives the runner. The loop yields errors, and they fall into two groups. An error that matches `anthropic.ErrSessionTerminated` under `errors.Is` is ignored. Any other non-nil error counts as a failure, which this example handles with `panic`. The deferred `runner.Close()` follows directly after construction.